**Schema-bound requests change the recovery**

Two agents lose a stream on a Claude message thread (beta) right after tool calls arrive. The first uses ordinary tools, so it answers the calls in its next message. The second has a strict tool or a JSON output format, so it must leave the calls unexecuted and start a fresh thread that omits the partial response and finishes on its own last message. Since the SDK thread helper may still hold that `assistant` message at the end of its params, the second agent removes it from `messages` before creating the thread.